**Q: Before I add it, I'm curious how widely used the TypeScript LSP plugin for Claude Code is. Has anyone put a number on that?**

Its listing in the Claude plugin marketplace on claude.com showed 212,522 installs. That figure is an install count as displayed on the listing at one point, so read it as a snapshot. The plugin it refers to is TypeScript LSP, described as a TypeScript/JavaScript language server for enhanced code intelligence, which gives Claude Code go-to-definition, find references and real-time error checking for TypeScript and JavaScript projects.